While reviewing a teammate's Claude Code plugin, a backend developer finds the same database schema pasted into the skill's main instructions and into a supporting document. He asks which copy should go.

The skill-development skill in Anthropic's plugin-dev toolkit advises against duplication: information should live in either `SKILL.md` or references files, not both. References files, kept in `references/` and loaded as needed, are preferred for detailed information unless it is truly core to the skill. Only essential procedural instructions and workflow guidance should stay in `SKILL.md`, while detailed reference material, schemas and examples move to references files.

The stated reason is that this keeps `SKILL.md` lean and makes information discoverable without hogging the context window. A schema is among the items named for moving out, so the developer would delete the copy in `SKILL.md` and keep the references file.